`/semester-handoff`, a skill in the legal-clinic plugin of Anthropic's anthropics/claude-for-legal repository, accepts two optional arguments. `--semester=YYYY-term` picks the semester and defaults to the current one. `--case=[case_id]` limits the run to a single case. The skill's argument hint reads:

```
argument-hint: "[--semester=YYYY-term (default: current)] [--case=[case_id] (for a single case)]"
```